**Sending a command to a session that is busy**

Rahul, a game developer, has a Claude Code job grinding through a refactor. He wants to rename it and check his usage, and later he may need to halt it, all without opening the whole conversation.

A peek reply fits: in agent view (research preview), he can peek at a session's row and reply from there. Two releases set the timing for commands sent this way.

Claude Code v2.1.287 made a command sent as a peek reply run when the session's current turn ends, including commands that run immediately at a session's own prompt. A reply that is exactly `/stop` stops the session at once.

Claude Code v2.1.290 then made `/model`, `/effort`, `/rename`, and `/usage` run right away when sent to a working session.

On v2.1.290 or later, Rahul's `/rename` and `/usage` take effect mid-turn, and `/stop` must be the entire reply.